**The example test for Claude Code self-hosted environments only asks Claude to repeat a phrase. That doesn't really exercise our custom MCP tools, does it? Am I allowed to change it?**

You're meant to. The stock script prompts Claude to say an exact string, called a sentinel, and asserts that it appears in the reply:

```bash
TURN1="e2e-probe-$(date +%s)-$$: say exactly 'ok: custom tools are reachable' and nothing else"
EXPECT1="ok: custom tools are reachable"
```

The second turn does the same with `TURN2` and `EXPECT2`, whose sentinel is `ok: follow-up delivered`. Replace both prompts and both sentinels with whatever exercises your setup. For your case, ask Claude to run one of your custom MCP tools and assert on that tool's output. Self-hosted environments are in public beta on Team and Enterprise plans.